**Measuring the use and value of Claude Code in Claude Enterprise**

Anthropic holds that usage and cost patterns stop resembling those of a standard chat tool as Claude takes on increasingly difficult and complex agentic work across an organization. It gave this reason on July 2, 2026, when it introduced richer admin analytics for Claude Enterprise together with model-level entitlements and spend alerts. Part of that release concerned Claude Code, which received two new tabs in the admin console.

The first tab covers usage. It reports active developers, session counts and top commands across the organization, and it is updated daily.

The second tab covers value. It summarizes usage and cost data so that admins can understand the value of Claude Code at a glance, and it produces three estimates: productivity lift, cost per commit and annual value. These figures are estimates, and the calculation behind them is open to inspection. Each formula is visible in the tab itself, and an admin can adjust the inputs.

Admins can also put questions to analytics chat, a feature in which they ask about usage in plain language. The same announcement said that it can now answer a much broader set of questions. Anthropic's examples are "Which teams doubled their Claude usage this month?" and "Where are we getting the most value per seat?" Claude replies with charts, which can be exported and shared with stakeholders.